**Company policy keeps us off the `inline-tools-2026-09-15` beta for now. How should we ship improved tool descriptions?**

Tie each version of the text to the conversations that started with it. Without that beta, the Claude API has no content block that can change a tool under the same name, so a running conversation should keep sending exactly the tool text it began with, and the revised wording goes out when a new conversation starts. Resist patching the entry in `tools[]` instead. That edit restarts the prompt cache and invalidates earlier thinking blocks, and returning those blocks gets a 400 on every account on Claude Opus 5.6, Claude Sonnet 5.6, Claude Fable 5.2 and Claude Mythos 5.2, possibly on other models that run the check as well.